**I've been asked to run our first look-back meeting after month-end. What should I ask the team?**

The close-management skill in Anthropic's finance plugin supplies five retrospective questions to ask after each close:

1. "What went well this close that we should continue?"
2. "What took longer than expected and why?"
3. "What blockers did we encounter and how can we prevent them?"
4. "Were there any surprises in the financial results we should have caught earlier?"
5. "What can we automate or streamline for next month?"

In the skill's typical 5-day close calendar, the retrospective takes place on T+5, the final day, and its purpose is to identify process improvements.